Some of a climbing gym's uploads are permanent, like the beginner's guide, and others are temporary, like this month's route-setting chart. The gym's Java tool marks the difference by adding "-temp" to names in its own database, and staff sometimes forget.

Uploads to the Claude Files API already carry this information. In the Java SDK, the `FileMetadata` object that describes an uploaded file has `expiresAt()`, which returns an `Optional`. The `Optional` is empty when the file has no expiry, so the check needs no naming convention:

```java
FileMetadata chart = client.files().upload(
    FileUploadParams.builder()
        .file(Paths.get("/path/to/routes.pdf"))
        .expiresInSeconds(2592000L)
        .build());

if (chart.expiresAt().isPresent()) {
    System.out.println("Temporary: " + chart.expiresAt().get());
} else {
    System.out.println("No expiry");
}
```

Use `client.files()` with no beta header, which requires SDK 2.56.0 or later. A displayed expiry is not a guarantee of deletion, since expiry isn't a guaranteed-deletion control.